**We have an existing tlog-tiles client. What does Anthropic's hash tile endpoint return, and will our URL building carry over?**

It carries over, because tile addressing in the Access Transparency transparency log (beta) follows C2SP tlog-tiles exactly. That includes the `{level}` and `{index}` path grammar, the `x001/234` index form for large trees, and the `.p/{width}` suffix for partial tiles. The Compliance API path is:

`GET /v1/compliance/transparency_log/tile/{level}/{index}`

The body is binary rather than JSON. It has content type `application/octet-stream` and consists of 32-byte SHA-256 hashes concatenated together. These hash tiles are the unit from which tlog-tiles clients compute proofs themselves. Authenticate with the same key and scope you use for the Activity Feed.